A data architect must tell her director how many internal systems a large drugmaker has actually wired up to its AI assistant, as opposed to how many it hopes to. She wants both numbers kept apart.

For Bristol Myers Squibb (BMS), Anthropic's case study "Speeding up new medicine discovery" gives both. BMS had connected dozens of internal data sources to Claude, and thousands more were under consideration. The connections were made via MCP integrations, which is the case study's term for the links between Claude and those data sources. The work served a company-wide goal of making decades of siloed data instantly accessible and actionable. In her note, the architect should record "dozens" as connected and "thousands more" as only being considered when the case study was written.